**Questions about the tools of the MongoDB fraud-review agent**

These answers concern the Claude Cookbook's Python example that connects Claude Managed Agents to MongoDB Atlas through custom tools run by the host application.

*What is an AP2 mandate?* AP2, the Agent Payments Protocol, is an open protocol for commerce driven by agents. It defines a Checkout Mandate and a Payment Mandate: signed, tamper-evident digital objects showing that a user authorized a payment and linked into an auditable chain.

*Is knowledge of the protocol required?* No. Since the agent reviews agent-initiated payments, it calls `verify_mandates` first, ahead of any behavioral analysis, and follows the verdict on validity, satisfied constraints and double-spend. The ES256 JWT work is contained in `ap2_mandates.py`, while the signed mandates and receipts are kept in MongoDB next to the transactions.

*Does every tool have a handler?* One does not. The `HANDLERS` map, which links tools to their host-side implementations, holds only the five data tools; these wrap the MongoDB retrieval builders and the AP2 verification. `escalate` is excluded by design, because the gate loop routes that call to the human resolver.

*Can the retrieval builders serve a different business?* Yes, all four are generic. Point `build_vector_pipeline` at a field embedded with any model, choose the searchable paths for full-text `$search`, and adjust the input weights of `$rankFusion` (MongoDB 8.0+) to lean semantic or lexical. For `$graphLookup`, set `connectFromField` and `connectToField` to the relationship in your data, whether that is citations, an org chart or a supply chain.